When `/ide`, IDE diff views, selection context and diagnostics stop working in a Claude Code (local mode) terminal session on a computer running the HIPAA settings example from anthropics/claude-code, the cause is that the example denies the `ide` server. That denial prevents connections to VS Code and JetBrains IDEs. The IDE server is built in, like the browser and computer use servers, and the MCP allowlist never evaluates any of them, so `settings-hipaa.json` names all three in `deniedMcpServers`.